**Briefing: the four use cases for Claude on Google Cloud**

*Subject.* Claude on Google Cloud lets a team run Anthropic's models with the infrastructure, governance, and scaling of Google Cloud. Anthropic positions it for building advanced AI agents and for getting a prototype into production sooner. On its Claude on Google Cloud page, Anthropic lists four use cases: AI agents, coding, customer support, and financial analysis. The descriptions below are Anthropic's own, and they refer to Claude generally, with no model version named.

*AI agents.* Anthropic says Claude is built for agentic workflows. It points to two qualities in combination: strong reasoning, and the conversational quality that collaboration between humans and agents requires.

*Coding.* Claude, by Anthropic's account, handles complex engineering tasks that would take hours or days. Anthropic attributes this to "top-tier performance on code, math, and reasoning."

*Customer support.* Three kinds of work are listed: ticket triage, complex inquiries, and multi-step support workflows. Anthropic says these are handled with the context and conversational tone that customers expect.

*Financial analysis.* This use case is described as two shifts. Teams go from entry-level analysis to advanced predictive modeling, and they move beyond manual processes to intelligent risk management.